Running on a member's own computer does not bring a Claude Code session under Anthropic's Business Associate Agreement (BAA), and neither does receiving the Claude Enterprise HIPAA configuration. Claude Code (local mode), which that configuration brings under the BAA, is limited to the terminal and Claude Desktop's Code tab. This leaves out the VS Code and JetBrains extensions: members can use them and the sessions get the HIPAA configuration, yet they are Not covered and must not handle protected health information (PHI).